**I work at a mid-sized lender, and my sense is that getting started with AI agents isn't the hard part anymore. The hard part is making them fit our regulatory and risk reality. Does Anthropic see it that way?**

It does. Anthropic's article "Building AI agents for financial services" (October 30, 2025) argues that for most organizations the real challenge isn't adopting AI agents. The difficulty lies in building systems that do several things at once: navigate complex regulations, manage risk in real time and protect customer assets, all while improving business outcomes. Anthropic frames this as the situation for most organizations rather than all of them, and it puts the weight on system design rather than on the decision to adopt.